A tutoring marketplace sends each student's homework questions to the Claude API, and one student has just closed their account. The developer's first idea was to overwrite the stored name with a blank and leave the record sitting there.

Claude Platform has a direct operation for this. A user profile is the record, with an ID starting `uprof_`, that you create for each end customer and attach to their inference requests. `DELETE /v1/user_profiles/{id}` removes the profile together with the details you supplied for it, including `name`, `external_user_details`, and `metadata`. It is meant for two moments: an end customer closes their account, or an end customer asks you to erase their data.

The tutoring team should confirm that it has the right ID before sending the call, because a user profile delete is permanent and can't be undone.